Kofi administers the agents at a bicycle repair chain. He deleted a memory that held an outdated parts price list and was surprised that its earlier states could still be found. He suspected the delete had failed.

What he found is expected behavior in the Claude API's memory stores (beta). Each change to a memory adds a memory version, and versions belong to the memory store rather than to the memory, so they stay after the memory is deleted. Each version is retained for at least the version retention period after it was written. The exception is deletion of the store itself, in which case that retention does not apply.

To clear the old prices from one particular version, Kofi redacts it with `POST /v1/memory_stores/{memory_store_id}/memory_versions/{memory_version_id}/redact`. Retrieved afterwards, that version has `content` set to `null`.